An IT administrator at a university routes all Claude Code traffic through a proxy by setting `ANTHROPIC_BASE_URL`. Since then, researchers report that their scripts and remote tool servers no longer appear inside session traces.

In Claude Code's beta tracing, W3C trace context lets a called service or command add its spans to the session's trace. By default, MCP (Model Context Protocol) requests and local commands get that context only when `ANTHROPIC_BASE_URL` is unset or points at the Anthropic API, and a proxy address is neither.

He first confirms that the proxy accepts unrecognized headers, because the setting is meant for proxies that do. Then he sets:

```bash
export CLAUDE_CODE_PROPAGATE_TRACEPARENT=1
```

With tracing active, Claude Code now passes trace context to model requests, to `http` and `sse` MCP requests, and to local commands.